**Our backend is in Go. Is there built-in support for reconciling Managed Agents live previews, or is that Python-only?**

Go is covered. The Python, TypeScript and Go SDKs each ship an accumulator helper for Claude Managed Agents (beta) live previews. It implements the accumulate-and-reconcile pattern, which turns incremental deltas into running text and then swaps in the final message.

With any other SDK you apply that pattern manually to the generated event types. Create an empty entry on `event_start`, append each `delta.content.text` under `(event_id, delta.index)`, replace the preview with the buffered `agent.message` that has the same `id`, and close anything unreconciled on `span.model_request_end`. Run one accumulator instance per stream connection.